A consultant builds internal tooling for several clients that use Claude. One client asks for a dashboard showing the labels available for its projects, and before quoting the work he needs to know whether every client can use the same code.

They can't all use it. The dashboard would call List Project Tag Values (`GET /v1/organizations/apps/project_tag_keys/{project_tag_key_id}/values`), which belongs to the Admin API for project tags. That API is in beta, and it is offered to eligible Claude Enterprise organizations. Being on Claude Enterprise is therefore the starting condition, and the organization must also be eligible.

A request from an organization without access to project tags returns `404`. The same status comes back when the header `anthropic-beta: ce-project-tags-2026-10-09` is missing, so the consultant checks that header before concluding that a client lacks access.